# Decision Guide: Where to Ask Each Credit Question in a Claude Workflow

A credit memo built with Claude uses three places: the first conversation in Claude Cowork, Claude for Excel and Claude for Word. Choose by the kind of work needed.

**Does the borrower meet policy?** Ask in the first conversation. Ratio analysis and the policy check happen there, ahead of any edits.

**What has moved since the previous credit cycle?** Go back to that same first conversation:

```text
what changed vs. the FY24 review — leverage, coverage, working capital
```

**Is an assumption too optimistic?** Have Claude test it against the borrower's own commentary, to see whether a cell should move:

```text
is my 8% FY26 growth too rich? what did the borrower actually say about the pipeline in their Q4 narrative
```

**Does a cell need to change?** Use Claude for Excel, with the spread (the underwriting workbook) open.

**How much room is left under the covenants?** Claude for Excel can build sensitivities, such as a covenant cushion view at +/- 5% revenue and +/- 100bp on an assumption like a lease.

**Where do covenants break under stress?** Ask Claude for Excel for a downside scenario in a new tab, for example revenue down 10%, gross margin down 200bp and opex held flat. Settle the base case first, then build the downside.

**Is it time to write the memo?** Open the memo template in Claude for Word once the spread is signed off.

**Should a missed covenant lead to a waiver request or a covenant reset?** That question stays with you. Claude retrieves the spreads and calculates the ratios; the credit decision is the user's.